A nightly job that must keep using a known-good agent configuration, even after teammates update the agent, should not rely on the default in Claude Managed Agents. Referencing the agent by its ID string, or by an object with no version, gives each new session the latest version at the moment it is created. The job names the version it trusts instead, shown here in Python:

```python
session = client.beta.sessions.create(
    agent={"type": "agent", "id": agent.id, "version": 3},
    environment_id=environment_id,
)
```

That is version pinning, written `{type: "agent", id, version: N}`.